The `tool_use` block in a Claude Messages API response represents Claude's call to a tool, such as a knowledge base search that returns `search_result` blocks. It is not always the first item in `response.content`, so code should iterate to locate it. This Python SDK snippet, where `search_knowledge_base` is the developer's own search function, yields `None` when no such block exists.

```python
tool_use = next((block for block in response.content if block.type == "tool_use"), None)
if tool_use is not None:
    tool_result = search_knowledge_base(tool_use.input["query"])
```